The "Share" button to the right of a project's name is where you add members to a private classic project in Claude, on Team or Enterprise plans with project sharing enabled. In the window that opens, enter people from your organization by name or email address, then select a permission level, "Can view" or "Can edit". For many people at once, paste a list of email addresses into the Add people or groups field. Members receive the project and its knowledge base, while your chats stay private unless you choose to share them.